An operations lead at a publishing house tracks increases to Claude spend limits in an internal Java tool. She wants it to show which increases were approved without a person acting on them, and so far she has noted those in a spreadsheet.

The Anthropic Java SDK (`anthropic-sdk-java`) addressed this in version 3.21.0, released on 2026-12-10, which added reporting of automatic approvals of spend-limit increases. Her tool needs 3.21.0 or later; version 3.20.0 carries the same date but did not include the change.

Version 3.21.0 had one other feature, the `mcp_server_name_invalid` error code. Developers on her team who connect MCP (Model Context Protocol) servers through the Claude API can add that code to their error handling after the same upgrade.